**Q: Could someone show me the whole request for a looped agent where Claude calls tools from code? I keep seeing fragments and can't tell where the container goes.**

The Claude Cookbook tutorial on Programmatic Tool Calling (PTC), from November 24, 2025, sends each request with these arguments, using the Claude API's beta messages endpoint in the Python SDK:

```python
MODEL = "claude-sonnet-4-6"
container_id = None  # before the loop starts

response = client.beta.messages.create(
    model=MODEL,
    max_tokens=4000,
    tools=ptc_tools,
    messages=messages,
    betas=["advanced-tool-use-2025-11-20"],
    extra_body={"container": container_id} if container_id else None,
)
```

The code execution container's ID travels in `extra_body` under the key `container`. Since `container_id` starts as `None`, the first request sends no container, and later ones send the ID read from `response.container.id`. The `ptc_tools` list contains your tools with `allowed_callers` set, plus the code execution tool. Single-turn workflows can omit the container.